After a phone call with the owner of a two-van landscaping company, a licensed agent has a page of rough notes. He doesn't yet know how the business should be categorized or whether MGT would be willing to insure it.

With the MGT Quoting plugin from the Claude marketplace, he can start from those notes. He describes the business in plain language, and Claude does three things: it classifies the business, checks it against MGT's appetite (the business that the insurer is willing to take on), and builds the quote together with him.

He also wonders whether the plugin handles only some of MGT's small-business commercial products. According to its listing, MGT Quoting covers all products the agent can quote through the MGT platform. Quoting output is not insurance advice, and the plugin is for licensed insurance professionals only.